A trade association's event coordinator has a sign-up sheet of members for a Zoom briefing, plus latecomers arriving one at a time and one person who has cancelled. The Invitation & Registration endpoints of the Zoom Meetings API, inventoried by the partner-built Zoom plugin for Claude in `anthropics/knowledge-work-plugins`, cover each case. A registrant is a person registered for the meeting.

```
POST   /meetings/{meetingId}/batch_registrants           addBatchRegistrants
POST   /meetings/{meetingId}/registrants                 meetingRegistrantCreate
GET    /meetings/{meetingId}/registrants                 meetingRegistrants
GET    /meetings/{meetingId}/registrants/{registrantId}  meetingRegistrantGet
DELETE /meetings/{meetingId}/registrants/{registrantId}  meetingregistrantdelete
```

The sheet goes through batch registration, each latecomer through the single `POST`, and the cancellation through `DELETE` with that person's `registrantId`. The two `GET` calls list everyone or fetch one person. The delete operation's ID is written entirely in lowercase. Paths follow the base URL `https://api.zoom.us/v2`.